`POST /v1/organizations/providers/google/projects/{project_number}/data_controls` and `POST /v1/user_profiles/{user_profile_id}/providers/google/data_controls` set encryption keys or buckets for Claude Models on Google Cloud (Google managed). Neither can be sent with a Console Admin API key, even after **Allow API keys to perform sensitive actions** is enabled in the Claude Console, as that key belongs to no user or service account. An access token sends them: `org:admin` scope for the first, `user:developer` or `workspace:developer` for the second.